Card payments sometimes bounce at Kofi's gym. This week there were three failures, each small, and he assumes none of them is big enough to matter.

The business-pulse skill in Anthropic's Small Business plugin would mark that week red. Its default rule for failed transactions looks at both size and count:

- Yellow: any failed transaction over 200
- Red: any failed transaction over 1,000, or 3 or more failures in the week

Three failures meet the count condition regardless of their amounts. A single failed charge of 350 would be yellow, and a single one of 1,200 would be red.

The amounts are in the business's own currency, so 200 and 1,000 mean units of whatever Kofi invoices in, with no conversion needed. He can edit these defaults in the skill's thresholds.md file.